**A server asked for its tools on every turn**

Kwame operates an MCP (Model Context Protocol) server for a hotel booking assistant, and its logs show a request for the tool list on each conversation turn. The client code strips assistant messages down to their text before resending them.

In the Claude beta Messages API, a response can carry an `mcp_tool_listing` content block, which holds the tool listing that an MCP server returned while that response was produced. Besides `type: "mcp_tool_listing"`, it has `mcp_server_name`, the server's name as `mcp_servers` declares it, and `tools`, the server's tools exactly as the response listed them.

The fix is to send the assistant message back unchanged, with this block included. The API then uses that listing for the matching `mcp_toolset`, the object that configures the server's tools, instead of asking Kwame's server again.